**I keep seeing the phrase "sage editor" attached to Claude. Who said that, and what did they mean?**

The phrase comes from Nathan Baschez, founder of the AI-powered writing platform Lex, in Anthropic's case study on his company. He was describing his impression of the output Lex got from Claude, which he found more natural and human-like. His words were: "Claude is like a sage editor. Its tone and personality give its answers a smarter, more human vibe. It feels less bullet point-y and less robot-generated." Tone was one of three factors, along with cost and output quality, behind Lex's choice of Claude as its primary AI model.